**One value changed twice: Argo CD with your own CA**

If your Claude Enterprise MCP tunnel is deployed with Argo CD and uses your own certificate authority (CA), repeating setup means editing one value before the sync and again after it. The value goes to `false`, a full sync is started, and then it returns to `true`. Its name is `setup.skip`. Installs without their own CA have only the first edit and the sync. Following a failed sync, use the fix for an Argo CD sync that fails at setup to start the sync.